**Two fields named `content` in one Bash result from Claude's code execution tool? I keep reading the wrong one.**

The result has two layers. The outer block is typed `bash_code_execution_tool_result`, and its `tool_use_id` equals the `id` of the `server_tool_use` call it answers. Its `content` is an object of type `bash_code_execution_result` holding `stdout`, `stderr`, `return_code`, and a second `content`: the list of files captured from the command's `$OUTPUT_DIR`. A command such as `ls -la | head -5` leaves no files there, so that list is `[]` (`stdout` shortened here):

```json
{
  "type": "bash_code_execution_tool_result",
  "tool_use_id": "srvtoolu_01B3C4D5E6F7G8H9I0J1K2L3",
  "content": {
    "type": "bash_code_execution_result",
    "stdout": "total 24\n...",
    "stderr": "",
    "return_code": 0,
    "content": []
  }
}
```